**How to set the Organization UUID for Claude Desktop on 3P**

In a third-party (3P) deployment of Claude Desktop, the managed-configuration key `deploymentOrganizationUuid` ("Organization UUID", a string, available since version 1.2581.0) identifies your organization. The Admin Console sets it automatically. Otherwise, follow these steps.

1. **Generate a UUID yourself.** The value is one that you create. It plays no part in authentication.
2. **Set it as `deploymentOrganizationUuid`.** The app then stores users' local data under this value and tags telemetry with it, which lets Anthropic support find your events.
3. **Keep it stable.** A change leaves data behind: sessions, skills and plugins stored under the earlier value do not move to the new one.

**If you skip the key.** Where the connection has an Anthropic sign-in, the app uses the organization of that sign-in. Where it has none, local data goes under a placeholder UUID that other unconfigured deployments share, and telemetry is tagged either with a value the app derives from your connection settings or with that placeholder.

**Where the ID appears.** Essential telemetry, meaning the crash, error and performance reports sent to Anthropic, carries the organization ID together with a random install ID. These reports include error messages and stack traces, the process that crashed, startup failure reasons, performance timings, and version and OS metadata. They can also include a few settings, such as the inference provider, and a one-way digest of a session ID. The app sends no memory dumps.